An operations analyst at a publishing house, Ingrid, is designing a spreadsheet of her company's automation accounts. Before drawing the columns, she asks a colleague which details Terraform can supply for each account.

Her colleague points to the `anthropic_service_accounts` data source in the Anthropic Terraform provider, which is in public beta. It returns a list called `items`, and every entry has ten attributes, all of them read-only and of type String:

- Identity and role: `id`, `name`, `description`, `organization_role`
- Creation: `created_at`, `created_by_actor_id`
- Last update: `updated_at`, `updated_by_actor_id`
- Archiving: `archived_at`, `archived_by_actor_id`

Ingrid can therefore plan ten text columns, because even the three time attributes ending in `_at` are Strings. Read-only means that a configuration reads these values and cannot assign them through the data source.

```hcl
data "anthropic_service_accounts" "all" {}

output "rows" {
  value = data.anthropic_service_accounts.all.items
}
```